**Q: Thin search results in /privacy-legal:reg-gap-analysis. What choices do I get?**

Four, along with a count of what the research tool returned. The reg-gap-analysis skill in the privacy-legal plugin of Anthropic's claude-for-legal repository scripts this message for Claude:

> "The search returned [N] results from [tool]. Coverage appears thin for [regime / topic]. Options: (1) broaden the search query, (2) try a different research tool, (3) search the web — results will be tagged `[web search — verify]` and should be checked against the issuing authority before relying, or (4) flag as unverified and stop. Which would you like?"

Web search is therefore available if chosen, but its results carry a tag and need checking against the issuing authority before anyone relies on them.